CodSpeed's plugin for Claude works via the CodSpeed MCP server, according to its Claude marketplace listing. Through that server, the listing says, users give Claude "granular profiling context." The listing states two purposes for this context: Claude can pinpoint bottlenecks, and it can autonomously iterate on performance. The plugin is made by CodSpeed and described as a performance testing toolkit.